`dotenvy::dotenv()` loads environment variables from a `.env` file at the start of the `#[tokio::main]` entry point in the Rust version of the Model Context Protocol (MCP) "Build an MCP client" tutorial. Its result is assigned to `_`, so a failure is ignored. The file is optional, because the `ANTHROPIC_API_KEY` value may come from the environment instead.

```rust
#[tokio::main]
async fn main() -> Result<()> {
    // .env is optional; the key may come from the environment instead.
    let _ = dotenvy::dotenv();
    // ...
}
```